**Mitigating information loss from context compaction**

Context compaction swaps Claude's conversation history for a summary, which drops some details. The Claude Cookbook (November 2025) names three mitigations: write custom summary prompts that preserve critical information, set higher thresholds for tasks requiring extensive historical context, and structure tasks modularly so each phase builds on summaries rather than raw details. With `tool_runner` in the Anthropic Python SDK, the first two map to `summary_prompt` and `context_token_threshold` inside `compaction_control`.

```python
compaction_control={
    "enabled": True,
    "context_token_threshold": 100000,
    "summary_prompt": """Preserve ticket IDs, priorities and teams. Wrap in <summary></summary> tags.""",
}
```